**Q: Which ethics guidance is Claude for Law School Clinics built around?**

ABA Formal Opinion 512 (2024) is the ethical framework that the Claude for Law School Clinics plugin, in Anthropic's claude-for-legal repository, operates within. As the plugin's README summarizes the opinion, lawyers may use generative AI but must ensure competence in the technology, maintain confidentiality, supervise outputs, communicate with clients about AI use where appropriate, and verify before relying. The README says the plugin's safeguards are built for this model: its labels, confidence indicators, verification prompts, and the explicit non-authority of research outputs.